**Q: We haven't picked a cloud vendor yet and may switch next year. Which Claude model avoids a rewrite of our model choice for a desktop-automation agent?**

Pick one of the six models that every supporting platform lists for the beta browser and computer use SDK toolsets, the Python and TypeScript classes that let Claude drive a browser or desktop through the Messages API:

- Claude Opus 5.5
- Claude Opus 5
- Claude Opus 4.8
- Claude Sonnet 5.5
- Claude Sonnet 5
- Claude Haiku 5.5

These appear on the Claude API, both Claude Models on Google Cloud offerings, Amazon Bedrock, Claude Platform on AWS and both Microsoft Foundry hostings. Each of the other supported models is missing from at least one platform. Claude Sonnet 5.6, for example, isn't listed for Amazon Bedrock.